Omar, a QA tester, likes to try the unhappy paths. He opens the prompt for switching warnings on and off and picks nothing. Later he tries again when one of the rule files can't be written. He wants to know what Claude is supposed to do in each case.

The hookify plugin's configure command covers both. If the user selects no rules, it tells Claude to report that no changes were made. If reading or writing a rule file fails, it tells Claude to inform the user of the specific error and to suggest manual editing as a fallback. Manual editing works because hookify rules are markdown files matching `.claude/hookify.*.local.md`, and toggling one means changing `enabled: true` to `enabled: false` or the reverse.